# Decision guide: how the platform affects Claude apps gateway rollouts

Where you run the Claude apps gateway changes two things during a rolling update: how many Postgres connections it needs and how long open streams survive.

**Connections.** Size for the most replicas alive at the same moment. That figure is the autoscaling maximum (or the fixed replica count without autoscaling) plus the extras started before old replicas stop. Compare it with what the database has left, which is `max_connections` minus other clients' connections and minus the reserved ones. PostgreSQL's `superuser_reserved_connections` is three by default, and a managed service can reserve more.

Consider a database with `max_connections` of 50 and two connections held by other clients, leaving 50 − 3 − 2 = 45. Six replicas with two extras, at the default `store.max_connections` of five, need (6 + 2) × 5 = 40 and fit. On Amazon ECS with default settings, and on Cloud Run, the extras can be as many again, so the same six replicas could need (6 + 6) × 5 = 60 and wouldn't fit.

**Open streams.** From v2.1.274, a gateway replica that receives `SIGTERM` in a rolling restart or scale-in stops taking new connections and drains in-flight requests for 25 seconds by default. It closes whatever remains and logs a warning containing `drain window over after`.

| Platform | Limit on the drain |
| - | - |
| Kubernetes | The `terminationGracePeriodSeconds` you set |
| Amazon ECS on Fargate | `stopTimeout`, at most 120 seconds |
| Cloud Run | Instance stops 10 seconds after `SIGTERM` |

If streams need more than 10 seconds to finish at shutdown, Cloud Run can't give them that time, whatever the drain window is. Kubernetes and Amazon ECS let you lengthen the drain, within the Fargate cap where it applies.